Priya maintains a customer-support chatbot written in TypeScript. After a dependency upgrade, her build fails because the functions she used to open and continue conversations no longer exist.

Her code relied on the v2 session API of the Claude Agent SDK for TypeScript. That API was deprecated in version 0.2.133 and removed in version 0.3.142 as a breaking change. The removal covered `unstable_v2_createSession`, `unstable_v2_resumeSession`, `unstable_v2_prompt`, `SDKSession` and `SDKSessionOptions`.

The replacement is `query()`, which handles both of her cases. For a multi-turn conversation, she passes `query()` an `AsyncIterable<SDKUserMessage>`, an asynchronous stream of user messages. To continue an existing session, she sets `options.resume`. Any code still importing the `unstable_v2_` functions or the two removed types has to move to `query()` before it can use 0.3.142 or later.